A files-only run needs no additional folder and no website, so a user who sees an unexpected request for either should refuse it. The run folder itself is the exception: it should be granted Read & write access when Claude Science asks for it. Staying nearby during the first few minutes is also recommended. This guidance appears in the README for Clinical Trial Forecast, a skill in Anthropic's `anthropics/life-sciences` repository.